Days after a network incident, Luis notices that a tutoring session saved by his education app has a gap in the middle. No run failed, so nothing alerted him.

His app uses a Claude Agent SDK `SessionStore`, an adapter that mirrors session transcripts to his own backend. When a batch of entries can't be written, the SDK drops it, continues the query, and emits a `{ type: "system", subtype: "mirror_error" }` message into the iterator. Luis should monitor for that message while looping over query results, because it is how an application detects store data loss.

Alerting matters most for runs resumed from the store. Such a run writes its local transcript into a temporary config directory that the SDK deletes when the run ends, so a dropped batch has no surviving copy afterward.